**I was told every GKE pod must map to a Google service account before it can federate to the Claude API. Is there really no way around that?**

That mapping is optional. GKE pods can use Workload Identity Federation (WIF) with the Claude API without binding Kubernetes service accounts to Google service accounts. Instead, they rely on the cluster's own OpenID Connect (OIDC) issuer together with a projected `serviceAccountToken` volume. The issuer URL has this form:

```text
https://container.googleapis.com/v1/projects/PROJECT/locations/REGION/clusters/CLUSTER
```

This issuer is specific to one cluster, unlike `https://accounts.google.com`, which issues Google-signed tokens across Google Cloud compute. The route follows the Kubernetes WIF pattern. The binding you heard about, made with the `iam.gke.io/gcp-service-account` annotation, belongs to the GKE Workload Identity path that produces Google-signed tokens.